**Organizations that cannot validate a plugin marketplace by API**

A Claude Platform (Claude Console) organization cannot call the endpoint that checks a public GitHub plugin marketplace for claude.ai, and neither can an organization that has HIPAA readiness enabled. Access is restricted to Claude Enterprise organizations. The restriction is not particular to one endpoint: it covers the whole Plugins API, of which Validate Plugin Marketplace Repository is one part.